Adspirer Retail Media Ads, a retail media plugin on the Claude marketplace, manages bids, placement multipliers and dayparting, according to its listing. It paces spend across the day and shifts budget toward what is converting. On the creative side, it writes and refreshes ad copy and headlines. The listing adds that the plugin flags anything that needs a human call.